"We upgraded the SDK, so broken calls can't fire any more," says the developer of a public library's hold-request agent, built in TypeScript on Claude Sonnet 5.6 with the tool runner (beta) and strict tools.

The upgrade fixes only part of it. A streamed final message can end with a `tool_use` block whose input is incomplete, and older Claude SDK tool runners can run it. Current releases keep other routes open. `generate_tool_call_response()` / `generateToolResponse()` runs that incomplete call, and so does adding the turn with `pushMessages()` or `setMessagesParams()`. With `run_tools_eagerly` / `runToolsEagerly`, a complete call can run before the stop arrives.

On Claude Opus 5.6 and Claude Sonnet 5.6, calls in a `schema_enforcement_failed` response must not run. Before using those methods, confirm that `stop_reason` is `tool_use` and that the stream has reached `message_stop`.